**Delivering a changed file that Claude shouldn't trust**

When a file that the user wouldn't expect Claude to trust is loaded or updated, its text should reach Claude only as a tool result. An application on the Claude API can ask Claude to open the file with a tool and leave the contents out of that instruction. Alternatively, it waits for the next user message and then adds two messages of its own: an `assistant` turn containing `tool_use`, followed by a `user` turn with the text in `tool_result`. This second approach is known as writing the tool call yourself.